Buried in the system prompt of a supplier-vetting agent is a sentence someone added two model generations ago, when buyers complained about constant chatter:

```text
hold all findings for the final response
```

The agent now runs on Claude Fable 5.1, and buyers complain about the opposite: nothing appears until the end. The developer drafts a new paragraph demanding frequent updates.

Deleting comes before adding. Some earlier models gave frequent updates while working, and lines like this one were written to quiet them. Claude Fable 5.1 already writes fewer updates by default during long tool-calling turns than Claude Fable 5, and such instructions suppress its narration further. Audit the prompt, remove every line that holds back narration, and see how the agent behaves. Add an instruction requesting updates only if buyers still want more.